# Specifying an input form for web tool filters

Suppose an internal dashboard lets colleagues edit the `web_search` and `web_fetch` settings of a Claude Managed Agents agent. The platform answers an invalid setting with a 400 `invalid_request_error` on agent create or update, and on session create or update that supplies `tools`. This specification splits the rules into those the form can enforce and those it can only report.

## Enforce in the form

These apply to both `allowed_domains` and `blocked_domains`.

- **Blank field:** omit the list or send `null`. Never send `[]`, which is rejected.
- **Count and length:** accept 1 to 64 entries of 1 to 255 characters, and refuse duplicates.
- **Shape:** refuse a scheme (`https://example.com`), a port (`example.com:443`) and IP addresses of any form.
- **Tolerated variation:** leave letter case and a single trailing `/` alone, since the platform ignores both.
- **International names:** ask for the `xn--` Punycode form, because non-ASCII text is rejected.
- **Local names:** refuse `localhost`, single labels such as `intranet`, and hosts ending in `.localhost`, `.local`, `.internal`, `.localdomain` or `.invalid`.
- **Too-broad names:** refuse bare TLDs and registry suffixes such as `com` and `co.uk`.

## Report from the response

A value can pass every check above and still fail for provider-dependent reasons: Anthropic's crawler may not be permitted to access the domain, `user_location.timezone` may be an invalid IANA zone, or `user_location.country` may be unsupported, in which case the message ends `not a country the search provider supports`.

List errors name the list and a zero-based index, as in `allowed_domains.0: IP addresses are not supported...`, so the form can highlight the offending row.